Last quarter's Claude cost export at an e-learning publisher had eight projects. This quarter's has nine IDs, and the newcomer begins with `chan_` and has no label in the developer's lookup table.

An upgraded project explains this. After an upgrade, Usage and Cost Analytics API reports by project (beta header `analytics-usage-cost-2026-08-24`) can list one project under two IDs: one that starts with `claude_proj_` and one that starts with `chan_`.

The prefix decides where to look up the name. For a `chan_` ID, call Get Project Usage and read `project_name`; Get Chat Project Usage is the wrong call for it. For a `claude_proj_` ID, Get Chat Project Usage is the one to use.

The lookup can still come back empty. Get Project Usage returns a `null` `project_name` for a private project, a deleted project, or a project with no name.